How a Claude deployment in Microsoft Foundry is hosted limits its geographic choices. A deployment hosted on Anthropic is global, while one hosted on Azure can be global or can confine inference to the United States as a US Data Zone Standard deployment. You make this choice during deployment configuration by selecting **Global** or **Data Zone** under **Region scope**.